**Turning fetched Wikipedia results into a report from an MCP server**

A research tool on a Model Context Protocol (MCP) server has gathered data from Wikipedia, and that data now needs to become a coherent summary. The developer can solve this in either of two ways. The first is to give the MCP server direct access to Claude so that it requests the summary itself. The second is to have the server write a prompt and let the MCP client call Claude over its existing connection and send the results back. That second approach is named sampling.